**Troubleshooting: a Managed Agents webhook arrived that nobody on the team triggered**

Several Claude Managed Agents webhooks originate from the platform or from a change to a related resource. Find the `data.type` below before assuming that someone acted on the resource directly.

**`memory_store.created`, but nobody created a store.** An Anthropic-operated process that clones one of your memory stores fires this event too. Fetch the store named in the payload to see what it is.

**`deployment.archived`, but nobody touched the deployment.** Check the agent: archiving or deleting it archives the deployment as a result. Look for an `agent.archived` or `agent.deleted` event, which may be delivered before or after.

**`vault_credential.archived` or `vault_credential.deleted`, but nobody edited credentials.** Check the vault that held them. Vault archival archives credentials, and vault deletion sends `vault.deleted` together with a `vault_credential.deleted` for every underlying credential.

**`vault_credential.refresh_failed`.** An MCP OAuth credential stored in a vault could not be refreshed. `data.vault_credential_id` identifies it.

**`deployment.paused`, but nobody asked for a pause.** A scheduled run failed with a non-recoverable error, and the deployment paused automatically. The causes to check are an archived subagent, an archived environment and a missing environment. A rate limit is not the explanation, since recoverable failures never auto-pause a deployment. The event type is the same for a requested pause, so ask colleagues as well. Once the deployment is unpaused, `deployment.unpaused` confirms that the schedule resumes.

**`session.thread_created`, but no new subagent was expected.** The session's advisor may be under consultation, which fires the same event as the coordinator opening a subagent thread.